Floor plans that an agent generated for an interior design app exist only in one session's working folder, and the developer needs them on another machine before retiring that session. Her first idea is a recursive copy that follows every link it meets.

A self-hosted Claude Managed Agents server offers two routes to a session's `/workspace` files. She can copy them from the container or pod while it is running, or she can mount the `/workspace` volume read-only. In both cases, the copy tool must be one that doesn't follow symbolic links, and `tar` is such a tool.

Timing matters as well. Pausing the agent ends its sessions' sandboxes, and an archived session can lose its volume at any time, so she copies before archiving. Afterward she confirms that the copy printed no error and that `tar -tf` lists the expected files.